**Q: `/ship` vs `/steward` in Claude Code: which one when? And is either free?**

Pick `/ship` when your change is finished. It opens a pull request if your branch lacks one, has Claude review the change, and then has Claude work on feedback and failing checks.

Pick `/steward` when a pull request is already open and you want to skip the review. A typical case is a pull request you opened earlier, where you don't need Claude to review the change.

On cost, both commands run in your own Claude Code session. The work they do counts toward your plan's usage, or toward your API billing if that is how you pay.